**The exam analogy for eval hill-climbing**

Picture a tutor who studies a pupil's wrong answers and adjusts the lessons. In hill-climbing a Claude-powered app, the tutor is the analyzer, which reads eval transcripts each round and proposes changes. The pupil is the model under test.

The default arrangement has homework and an exam. Homework is *train*, which the analyzer reads. The exam is *test*, made of all other cases. It is taken every round alongside train, the analyzer never opens it, and its mark determines the winning round and the headline figure.

A large question bank of about 150 cases or more permits a mock exam. This optional *validation* slice is scored each round to choose the winner, and test is reserved for the end, which keeps the final number clear of round selection. Most evals do not need the added bookkeeping.

Sometimes no exam can be set aside, because the set is small or the metric spans cases, as ranking and pairwise ordering do. Then everything is scored each round, prompts are repeated (reps) to reduce noise, and the analyzer reads a few targeted failures. Such scores carry the label *directional*. An improvement that holds across reps is real, but the headline suits iteration and not publication.

The answer key is a separate matter and concerns the pupil. Reference answers, rubrics and expected outputs belong only to the grader that scores the output. They must be absent from the model's system prompt, its readable tool results, files that its bash or code-execution tool can open, and fixtures mounted in its container. The key has to be structurally out of reach, since an instruction not to look offers no protection.